An invalid token error is what a user-level Zoom OAuth app receives when it passes a `userId` to the Zoom REST API. Server-to-Server OAuth apps face the opposite requirement and have to supply a real `userId` or email, as in `https://api.zoom.us/v2/users/HOST_USER_ID/meetings`. Only account-level OAuth apps are free to pick. The Zoom plugin's `build-zoom-rest-api-app` skill (anthropics/knowledge-work-plugins) groups these cases as the rules of the `me` keyword, which is mandatory for the first app type, forbidden for the second and optional for the third.